An account manager at a logistics firm looks at her afternoon: a sync at 3pm, a slide due for her team, and a client still waiting for a recap email. All three depend on things said in recent meetings, and she would rather not reread every record herself.

The Meeting.ai listing in the Claude marketplace gives example requests that match these chores. After connecting Claude with her Meeting.ai account, she could ask Claude to brief her before the 3pm sync by finding what was decided about pricing in last week's update. She could ask it to create a slide based on the decision from yesterday's project standup. For the client, the listing offers "Draft the follow-up email for my last client meeting, with decisions, owners and next steps". A fourth example is "Summarize the decisions and action items from my last meeting".